Cost per click, compared across campaigns, reveals only which ad creative drew attention; it says nothing about what the ads produced. That is the limit for the many small accounts with neither a pixel nor a conversion event, since clicks are all they have. Any later advice would rest on nothing without conversion data, so fixing tracking comes before changing budgets. Anthropic's Small Business plugin sets this order, "tracking before optimization," for Claude in its ad-manager skill.